**Main agent has an allowlist. What happens if a subagent adds a blocklist, versus its own allowlist?**

Both choices stay within the main agent's limits in a Claude Managed Agents (beta) multiagent session. Take an agent in the `predefined_agents` list of `subagents`, with the session's agent allowing `example.com` for `web_fetch`, which also covers its subdomains.

If the listed agent sets `blocked_domains` to `api.example.com`, it retains the session agent's `allowed_domains` and loses that host inside it. It can still fetch `docs.example.com`.

If the listed agent instead sets its own `allowed_domains` to `docs.example.com`, it reaches only hosts covered by its list and the session agent's list together. Here that means `docs.example.com` and its subdomains, and not the bare `example.com`. The same rules hold for `web_search` lists.